**Q: I'm putting several charts side by side for comparison. My hunch is that they should all use one axis range instead of each scaling to its own data. Am I right, and is there anything else to check for accuracy?**

Your hunch matches the data-visualization skill in Anthropic's Data Analyst plugin (anthropics/knowledge-work-plugins). Its principle of consistent scales across panels says to use the same axis range when comparing multiple charts. Two more of its accuracy principles apply here. When the data is uncertain, show that uncertainty with error bars, confidence intervals or ranges. Label your axes as well; in the skill's words, "Never make the reader guess what the numbers mean".